**Shopping by Outfit: J.Crew's Style Advisor**

Online shopping usually proceeds one product at a time. A customer who finds a sweater has the sweater and nothing else, and must run a new search for the pants and another for the shoes that go with it. J.Crew set out to change that pattern, and on November 12, 2026, it launched Style Advisor, an AI stylist on JCrew.com that uses Claude, Anthropic's family of AI models, to help customers shop by complete outfit.

The approach rests on a practice that is much older than the tool. For more than 40 years, J.Crew's own stylists have assembled complete looks by balancing proportion, color and layering, and by pairing pieces in unexpected ways. Style Advisor carries that expertise online and applies the styling principles that a J.Crew stylist would use in a store.

A session begins with a description of a need. A customer might ask for an outfit for a beach wedding or for a first job interview, and Style Advisor replies with whole looks taken from J.Crew's own photo shoots. The first answer is not the end of the exchange, because the customer can keep refining the request from there. Anthropic's article on the launch describes the result as shopping that becomes "a visual conversation."

On launch day, Style Advisor covered women's and men's styles and was available in the U.S.